**Three things an MCP tool description should state**

What a tool does, what its parameters are, and what shape its return value takes: these are the contents expected of a tool description in a Model Context Protocol (MCP) server. The summary of functionality should be concise, the parameters should each be described, and the return type schema should be given. That three-part list is the "Tool Description" guidance of mcp-builder, a skill published by Anthropic in the GitHub repository anthropics/skills.